**Q: An outcome evaluation in my Managed Agents session came back `failed`, yet the OpenTelemetry span status says `OK`. Shouldn't it be `ERROR`?**

That is the expected status. On the `anthropic.session.outcome_evaluation` span that the Claude API emits, the status is unset when the result is `interrupted` and `OK` for every other result, `failed` included.

To find unsuccessful evaluations, filter on the attribute `anthropic.session.outcome_evaluation.result` instead of the status. It is a `string` holding the iteration's result, with five possible values:

- `satisfied`
- `needs_revision`
- `max_iterations_reached`
- `failed`
- `interrupted`